# Post-upgrade review: five findings from a 0.14.0 to 0.20.0 move on Docker Compose

This illustrative review covers a team that upgraded self-hosted Claude Managed Agents on one Docker host.

**Root cause.** The team made the changes that apply to 0.15.0 and stopped there. A deployment on 0.14.0 or earlier has an additional set of changes. Had the release been older than 0.13.0, the `CHANGELOG.md` in the 0.13.0 archive would have applied as well.

**Finding 1: the server did not start.** The old deployment had no encryption key, and releases after 0.14.0 need one to start. The team set `CMA_STORE__CREDENTIALS_ENCRYPTION_KEY`, one of the database settings.

**Finding 2: stored credentials failed.** A deployment that had no key before the upgrade must run `cma-server reseal` afterward. Until the team ran it, the credentials didn't work.

**Finding 3: remote clients could not connect.** Port 8400 now listens only on `127.0.0.1`. The fix was a TLS proxy on the Docker host.

**Finding 4: research agents behaved in two ways.** Web tools are off by default after 0.14.0. One agent named `web_search` and left it on, so it couldn't start sessions. The other agents lost `web_search` and `web_fetch` without any error, which took longer to notice. Turning on web tools addressed both cases.

**Finding 5: a paused session ran again.** An engineer had paused that single session in 0.14.0, and such sessions can run after the upgrade. Pausing its agent before upgrading would have kept it stopped. That step stops all of the agent's sessions, so the owner would have needed to accept that cost beforehand.